Seven states are to be specified in a developer handoff made with Anthropic's design plugin. The list begins with default, hover and active, continues with disabled and loading, and ends with error and empty. It is given under the principle "Show all states", one of four principles in the `design-handoff` skill from the anthropics/knowledge-work-plugins repository on GitHub.